The payment instructions are the final step of signing up for Claude Pro on Claude for Android. Following them completes the in-app purchase. Both routes in Settings end at this step: the one that begins with "Upgrade" on the "Want more Claude?" card, and the one that begins with the button starting with "Get Pro plan" on the "Claude Pro" card.